**Need an allowlist: which Claude models won't reject thinking type `"enabled"`?**

Five models accept extended thinking (`"enabled"` with `budget_tokens`): Claude Mythos Preview, Claude Opus 4.6, Claude Sonnet 4.6, Claude Opus 4.5 and Claude Haiku 4.5, with the two 4.6 models marked deprecated for it. Add four older ones: Claude Sonnet 4.5, Claude Opus 4.1, Claude Opus 4 and Claude Sonnet 4. On platforms that still serve them, extended thinking is the only thinking type they have, so check each one's deprecation status before relying on it. Every other model in Claude Platform's list of thinking types by model returns a 400 error when a request sends `"enabled"`.